**Q: If I strip retries out of my latency numbers, don't I lose what users actually feel? I'd like to keep that somehow.**

You can keep both views, and the audit checklist in Anthropic's eval-audit-and-sweep skill asks for exactly that. Each trial's record should hold the number of attempts, the total wall-clock time including retries and backoff, and the reason for each failed attempt. These sit in fields separate from the clean time-to-first-token (TTFT), time-to-last-token (TTLT) and output-tokens-per-second (OTPS). The clean metrics are for comparing models, and the wall-clock figure is for understanding what a real user would experience. The checklist warns that collapsing them into one number loses the ability to tell which is which.